A backend developer at a logistics company has just read a blog post about designing systems in which language models carry out multi-step work. The ideas made sense to her, but she wants to see running code before she proposes anything to her team.

The post is "Building Effective Agents" by Erik Schluntz and Barry Zhang, published at anthropic.com/research/building-effective-agents. Its reference implementation is the Building Effective Agents Cookbook, which lives at `patterns/agents` in the GitHub repository anthropics/claude-cookbooks. The cookbook contains minimal example implementations of common agent workflows that the post discusses, so she can match the ideas she read to code. To use it, she opens `patterns/agents/README.md` in that repository and follows its links to the Jupyter notebooks, which hold the detailed examples.